**In Go, what am I allowed to put in `MCPServerURL` for a WAG credential? Our server's hostname has an accented letter in it.**

The hostname has to be ASCII, so a URL containing an accented letter doesn't fit. `MCPServerURL` is Go's name for `mcp_server_url` (`mcpServerUrl` in Java, `mcpServerURL` in PHP, `McpServerUrl` in C#) on a workload authorization grant credential in Claude Managed Agents (beta). It holds the server's `https` URL as declared on the agent, under these rules:

- At most 2,047 characters.
- The default port.
- A public ASCII hostname with no trailing dot.
- No username or password.
- Not an MCP tunnel.

A value such as `https://mcp.example.com/mcp` satisfies all of them.